`app.sendMessage`, the method that sends Claude a message from an MCP App, belongs in code that responds to a user action. A view (one rendered instance of the app's UI in Claude) should call it when the user clicks or presses a key in that view. It shouldn't call the method as the view loads, and it shouldn't call it on a timer. Tying the message to a click or key press means the user expects what happens next in Claude.